**How long a signed-in stream outlives its token**

A chess-tutoring company's staff watch their lesson-building agent's events live, logging in through single sign-on on a self-hosted Claude Managed Agents server. After stopping a suspect sandbox, the developer lists every connection that might still be open and asks which ones will close without intervention.

An event stream that a single sign-on token opened has a built-in end: it closes a minute after that token expires. For those streams, the cutoff is the token's expiry plus one minute.

Streams opened with other credentials behave differently. One that a leaked key or worker token opened can stay open until the servers are restarted, and a restart erases a server that has no database. The developer therefore sorts her list by the credential that opened each stream, and weighs a restart for the key and worker-token ones.